**Q: Noob question: "$10 / $50 per MTok" on Claude Mythos 5 means what, exactly? And can I pay less if I'm not in a hurry?**

MTok stands for one million tokens. The first figure is input and the second is output, so Claude Mythos 5 has a base price of $10 per million tokens you send and $50 per million tokens it generates. Sending 500,000 tokens and receiving 100,000 costs $5 plus $5, or $10 in total.

Requests made through the Batch API get a 50% discount on both input and output. That brings Claude Mythos 5 to $5 and $25 per million tokens, and the same example drops to $5. The model itself is open only to organizations verified through Anthropic's verification programs.